**Fewer permission prompts, with a classifier reviewing actions**

Claude Code can carry out most actions without stopping to ask, by handing the review to a classifier model. That model checks for three things: scope escalation, untrusted infrastructure, and prompt injection. An action it considers risky is blocked. One exception to the prompt-free flow remains, since any action matched by an explicit ask rule you have set brings up a question before it runs. The permission mode that works this way is auto mode.